An entry of type `char_location` identifies a character range in a text document that Claude's web fetch tool retrieved. Such entries sit in the `citations` array of a text block in the answer, once the tool definition has `"citations": {"enabled": true}`:

```json
{
  "type": "char_location",
  "document_index": 0,
  "document_title": "Article Title",
  "start_char_index": 1234,
  "end_char_index": 1456,
  "cited_text": "..."
}
```

The two index fields mark the range, and `cited_text` holds the cited passage.